An estimator building a customer quote wants the finishing bid that came in last week. He asks where the figures were kept and whether he will find the supplier's PDF there.

The supplier-quote-request skill of the Claude for Manufacturing plugin saves each bid ingested at step 11 on the Open work page, the same page that holds its tracking table, under this pattern:

```
sourcing/<event-id>/<supplier-slug>.bid.txt
```

The table's Response cell points to that path, as in `bid 2026-10-22, sourcing/SRC-2026-10-14-PN-4471-B-BO/example-finishing.bid.txt`.

He will not find the PDF at that location. The saved file is the bid record defined in `shared/contracts/supplier-bid.md`, not the supplier's PDF or email. No copy is needed, because `source_ref` already points back to the original, and he can follow it to the supplier's own document.